**Caching tool definitions in the Claude Messages API**

An application that sends the same tools with every request can store them in the prompt cache. The mechanism is an explicit cache breakpoint: a `cache_control` field placed on the item where the cached prefix should end. For tools, that item is the last entry in the `tools` array, and the field sits beside `name`, `description` and `input_schema`.

```json
{
  "model": "claude-opus-5-6",
  "max_tokens": 1024,
  "tools": [
    {
      "name": "get_weather",
      "description": "Get the current weather in a given location",
      "input_schema": {
        "type": "object",
        "properties": { "location": { "type": "string" } },
        "required": ["location"]
      }
    },
    {
      "name": "get_time",
      "description": "Get the current time in a given time zone",
      "input_schema": {
        "type": "object",
        "properties": { "timezone": { "type": "string" } },
        "required": ["timezone"]
      },
      "cache_control": { "type": "ephemeral" }
    }
  ],
  "messages": [{ "role": "user", "content": "What is the weather and time in New York?" }]
}
```

Only `get_time` is marked, yet `get_weather` is cached too. The marked tool and every tool ahead of it form a single prefix.

Usage figures confirm the behavior. The first response reports the token count of all tool definitions in `cache_creation_input_tokens`. Requests that follow within the cache lifetime report those same tokens in `cache_read_input_tokens`.

Tool definitions can also be pre-warmed, meaning loaded into the cache by a `max_tokens: 0` request before users arrive. Such a request must not set `tool_choice` to `{"type": "any"}` or `{"type": "tool", ...}`. Those values imply output that a zero-token budget cannot deliver, so the API answers with an `invalid_request_error`. The same error results from `stream: true`, from extended thinking (`thinking.type: "enabled"`), and from structured outputs (`output_config.format`).